Every morning a DevOps engineer on Linux picks "Yes, and don't ask again" in Claude Code, and the choice fails to save. Restarting Claude Code hasn't helped. She has sandboxing enabled with filesystem isolation on.

Running `claude doctor` or `/status` can reveal the cause: the warning "Sandbox mask files left behind at write-deny paths." A mask file is a 0-byte read-only placeholder at a path the sandbox denies writes to. When one sits where a settings file belongs, such as `.claude/settings.local.json`, it makes "Yes, and don't ask again" fail to save. A restart changes nothing because the sandbox binds the file read-only again on every start.

The warning appears on Linux and WSL2. The fix is to quit every Claude Code session that can write there, let their leftover commands finish, and delete the file with `rm <path>`.